"Custom Meeting UI (Web)", "Custom Video" and "Prebuilt Video UI" are three interface guides in the use-case index of `zoom-general`, a skill in the partner-built Zoom plugin of anthropics/knowledge-work-plugins. The first uses the Meeting SDK Component View to put a custom UI around a real Zoom meeting. The second helps decide between the Video SDK and related components for custom session UX. The third relies on the UI Toolkit for faster delivery of a UI based on the Video SDK.